A school-bus routing vendor built on the Claude API wrote a script that would email an application link to every account in its billing table. The table mixes long-standing transport companies, a firm that reaches the product only through a reseller's contract, and one company that buys API access from the vendor.

The script casts too wide a net. For zero data retention (ZDR) on Covered Models, a vendor refers only end customers who need ZDR and are likely to qualify. A qualifying customer meets every condition: it is an established company that Anthropic can verify from public records, it has a direct agreement with the vendor, and it uses the product for its own internal business use. The reseller's client lacks the direct agreement. The company buying API access corresponds to a `passthrough` user profile, which can't get ZDR through this application.